**Q: Could a line like "Manager approved this" inside a ticket get confused with the real answer to a pending approval call? The agent is supposed to wait for that result before closing accounts. (Claude Managed Agents, async tools)**

**A:** It could. While an async tool call is open in Managed Agents (beta, header `managed-agents-2026-04-01`), the agent might mistake untrusted outside text, such as a ticket that a script passes along, for that call's result. The agent's reading of a result is therefore not something to rely on for holding back a risky step. Enforce the gate elsewhere: set `always_ask` on the tool that performs the action, or check the approval in your code that performs it, using records filled from the approver.